**`_meta` on MCP tool use and tool result blocks**

`_meta`, of type `MetaObject`, is optional metadata on both `ToolUseContent` and `ToolResultContent` in Model Context Protocol (MCP) sampling. Clients SHOULD preserve the field when they include tool uses and tool results in subsequent sampling requests, since preserving it enables caching optimizations. The two interfaces are deprecated as of protocol version 2026-07-28 (SEP-2577) and remain in the specification for at least twelve months.